**When Claude for M365 traces reach Anthropic despite a configured collector**

Traces and logs from Claude for M365 can arrive at Anthropic, with unlisted fields stripped by the allowlist filter, during two windows. The first lasts until the collector setting has loaded. The second starts with a failed read of that setting and ends at the next successful one. These windows apply to a custom OpenTelemetry collector set in the claude.ai admin console. With the settings loaded, the collector is the sole recipient of traces and logs, while Anthropic continues to receive metrics.